**Which Go type holds a retrieved passage for cited RAG?**

A Go service pulls matching paragraphs from a product manual and wants Claude's reply to cite them. This pattern is retrieval-augmented generation (RAG) with citations, and the Claude API has a dedicated content block type for the retrieved text. In the Anthropic Go SDK, the type to construct is `anthropic.SearchResultBlockParam`, and the block it represents is called `search_result` in the API.

```go
passage := &anthropic.SearchResultBlockParam{
    Source:    "https://manual.example.com/setup",
    Title:     "Setup",
    Content:   []anthropic.TextBlockParam{{Text: "Charge the unit before first use."}},
    Citations: anthropic.CitationsConfigParam{Enabled: anthropic.Bool(true)},
}
```